**One-hour Graph tokens for the local Microsoft 365 connector**

Standard Microsoft Graph tokens last one hour, and with them a revocation in Entra waits for the access token already in use to run out. An administrator of Claude Desktop on 3P who wants this behavior in place of Continuous Access Evaluation-capable tokens, which live up to about 28 hours and stop within minutes of revocation, chooses it on the local Microsoft 365 connector's entry. The setting is `continuousAccessEvaluation` with the value `disabled`, a field read by Claude Desktop from version 1.49585.0.